A parking operator's agent has four background audits going. The garage audit finishes by pointing Claude to tools that it may need next, and the Messages API rejects that message with the 400 error ``a `tool_result` that holds a `tool_reference` block``. Stripping the pointers would pass, but Claude doesn't receive removed content.

When a progress update or a call-ending late result has `tool_reference` blocks that Claude might need, turn that one async call into an ordinary call. End the call, replace its first result in `messages` with one final result holding only those blocks, and remove its late results and any emptied `user` message. If `messages` then end with Claude's response, add a `user` message.

The other three audits can stay async, and the wait tool stays in `tools`. The edit invalidates the prompt cache from the first edited message on and can fail the thinking-block prefix check.